**Billing question on the Anthropic-run Claude offering in Google Cloud: do I write to Anthropic?**

*It has "Anthropic managed" in the name, so I assumed Anthropic handles everything, including our charges.*

No, take that one to Google Cloud Support at https://cloud.google.com/support. Anthropic runs the Claude API behind Claude Models on Google Cloud (Anthropic managed), but Google Cloud handles access and billing for it. You reach the API through your Google Cloud project.

Three subjects belong to Google Cloud Support: your Google Cloud account, access, and billing. A charge that you don't understand falls under billing, so it goes there. Anthropic Support is the contact for a different set of subjects, namely Claude itself, including models, API errors, and rate limits.